Identity engineer Samira keeps her organization's configuration in version control and applies it with a nightly Python job. The job needs to compare the issuing parties described in her files against the ones on record, add any that are missing and correct any that have drifted.

Federation issuers in the Anthropic Python SDK give her those operations through the beta resource `client.beta.organization.federation.issuers`:

```python
issuers = client.beta.organization.federation.issuers
existing = issuers.list(**params)
issuer = issuers.create(**params)
issuer = issuers.retrieve(federation_issuer_id)
issuer = issuers.update(federation_issuer_id, **params)
```

The HTTP base path is /v1/organizations/federation_issuers, spelled with an underscore even though the Python attributes are nested as `federation.issuers`. `list` and `retrieve` use GET, while `create` and `update` use POST, with `retrieve` and `update` adding /{federation_issuer_id} to the path. Samira receives `SyncPageCursor[BetaFederationIssuer]` from `list` and a single `BetaFederationIssuer` from the other methods.